**What credential reads a Safety Case's flagged messages on Claude Platform?**

Also, we have several workspaces. Do I need one credential for each?

**Answer:** Get an access token with the scope `flagged_messages:read`. On Claude Platform, that token lets you read the flagged messages listed in your Safety Cases through the Safety Cases API, a beta part of the Compliance API. You must hold the admin role in your Claude Console organization to get it. There are two routes: a CLI sign-in on your own computer, or Workload Identity Federation for a workload.

One token is enough for all your workspaces. Its reach is the whole organization, and that stays true even when you obtained it for a single workspace.